**What should I append to the conversation after running Claude's tools in Java?**

*I was going to strip out the thinking blocks and send each result as its own message. Sensible?*

Do neither. On every pass of a manual tool loop with the Anthropic Java SDK's beta Messages API, add two things in order. First comes Claude's response exactly as received, thinking blocks included, via `addMessage(response)`. Next comes a single user message that holds one tool_result block for every tool_use block in that response.

```java
createParamsBuilder
    .addMessage(response)
    .addUserMessageOfContentBlockParams(toolResults);

response = client.beta().messages().create(createParamsBuilder.build());
```

`createParamsBuilder` is the beta `MessageCreateParams.Builder`, `response` is the `BetaMessage` that requested tools, and `toolResults` is a `List<BetaContentBlockParam>`. If the response held three tool calls, that list has three entries and they travel together.